**Do we have to use Anthropic's eligibility list for ZDR, or can we apply criteria instead?**

That depends on whether Anthropic has approved your eligibility criteria in writing. If it has, apply those criteria to each end customer (each of your platform's own customers) and keep a record of three things: the criteria, the date, and the result. Without written approval, get Anthropic's eligibility list and check against that. Criteria that your team drafted but Anthropic hasn't approved in writing don't qualify anyone for zero data retention (ZDR) on Claude Platform. In either case, the end customer also needs a direct agreement with you to be eligible.